Anthropic's guide "The AI Investment Firm" states a two-part outcome for using Claude in trading and execution. Traders get same-day answers to cross-asset questions. Engineers can diagnose incidents faster, because when fills or latencies look wrong, agents gather evidence from logs, tick data and configuration and rank the likely causes.